Values like money, health, and messages in a widget Claude built for your iPhone or iPad are ones Claude tries to mark as private, though some can be missed. Marking alone doesn't conceal them when the device is locked. For iOS to hide marked values, go to Settings > Face ID & Passcode and turn off Lock Screen Widgets. This concerns custom widgets in the Claude app, available in beta on Pro, Max, and Ultra plans.